`allowClaudeInChromeWithManagedMcp` does not override Claude Code's MCP denylist. Setting this managed key to `true` (v2.1.282 or later) lets the built-in Claude in Chrome server run alongside a deployed `managed-mcp.json`. The `deniedMcpServers` setting, which blocks specific MCP servers, still applies. If it holds an entry for `claude-in-chrome`, the server stays blocked in terminal sessions regardless of the key being on.